`async_tools`, once accepted for a Claude Managed Agents session (beta, header `managed-agents-2026-04-01`), survives a later change in availability for new sessions. Should Anthropic stop offering async tools for new sessions, the sessions that already exist retain them. The withdrawal shows up at creation time: a new request with the field gets a 400 with code `async_tools_unsupported` and a message that includes `is not available for this session`.